**Joined on Firefox, but audio and video don't work**

A Zoom Video SDK web session on Firefox can join successfully and still have flaky or blank media. The remedy in the Zoom plugin's troubleshooting guide is three changes to the Content Security Policy (CSP): allow `worker-src blob:`, keep the required Zoom domains in `script-src`, and add the following to `script-src`.

```text
'wasm-unsafe-eval' 'unsafe-eval'
```

These changes matter because, by the guide's account, the CSP was blocking the WebAssembly execution used by `js_media.min.js`.